**Two employees asked our Claude-based HR bot the same question about leave and got answers resting on different facts. Would forcing JSON with structured outputs fix that?**

Structured outputs is the feature for JSON that follows a schema, so it addresses the shape of a reply. Your problem is the information behind the reply, and the technique for that is retrieval. With retrieval, you supply a fixed set of information, such as your policy articles, and ground Claude's responses in it. Anthropic recommends this for tasks that need consistent context, and names chatbots and knowledge bases as typical cases. For your bot, place the leave policy entries in the prompt and instruct Claude to check them first, so that both employees' answers draw on the same text.